Movena is a plugin listed in the Claude marketplace, and its job is to connect Claude to Movena. The listing describes two groups of users. Gym owners and staff use the plugin to ask Claude about leads, member check-ins, bookings and their gym. Gym members use the same plugin for a narrower subject: questions about their own training.